**If I ask Claude for a "research roadmap" document, won't I just get a list of citations?**

The one in Claude Academy's literature review example held a good deal more. There, Claude searched PubMed on the gut-brain axis and mood disorders and produced the research roadmap, a Word document meant to guide the whole review. It contained a visual overview of how the papers were distributed across study types and a detailed profile of each priority paper, with a relevance rating and key findings. The categories were color-coded, and space for notes ran throughout. The prompt had explicitly asked for visual hierarchy, color-coding by study type, and room for notes.